**The Figma handoff description in Anthropic's skills guide**

Chapter 3, "Planning and design", of Anthropic's "The Complete Guide to Building Skills for Claude" includes a sample skill description labelled "specific and actionable". A skill's description is the frontmatter field in its SKILL.md file that tells Claude what the skill does and when to use it. The sample covers the job, names the relevant file type and lists phrases a user might say:

```yaml
description: Analyzes Figma design files and generates developer handoff documentation. Use when user uploads .fig files, asks for "design specs", "component documentation", or "design-to-code handoff".
```